# Decision guide: will a new token fix this MCP tunnel client error?

The tunnel client of a Claude Enterprise MCP tunnel expects a connect token, which is a different credential from the setup token. Four log messages look like authentication trouble, and replacing the connect token solves only some of them. The guide applies to research preview tunnels only on release 3.0.0 or later.

| Log message | New token? |
| --- | --- |
| `HTTP 401 Unauthorized` | Yes |
| `invalid credential` | For one cause of five |
| `HTTP 403 Forbidden` | No |
| `HTTP 503 Service Unavailable` or `authentication service unavailable` | No |

**401.** Look at the token's status on the tunnel's page, then replace the connect token. If a setup token or some other key was stored in its place, that key remains valid. Look for other uses before revoking it, because revocation cuts those off too.

**`invalid credential`.** Match the cause:

- The connect token belongs to another tunnel: replace it. The old token is listed on that other tunnel's page, and it should be revoked only if no install there uses it.
- Your tunnel ID doesn't match the tunnel's page: correct it.
- The tunnel is archived: create a new tunnel, since archiving is permanent.
- The tunnel is a research preview one for chart 2 or earlier, marked "This is a beta tunnel": follow the upgrade from research preview.
- Your plan or compliance configuration rules out tunnels: contact your Anthropic account team.

**403.** Go through each restriction that your organization uses. An Owner adds a missing egress address to the IP allowlist. A forward proxy must allow WebSocket upgrades, and any Tenant Restrictions list must include the tunnel's organization.

**503.** Wait for the tunnel client to retry.